`mcp-proxy` is the tunnel stack's own proxy in a Claude Enterprise MCP tunnel, and it runs from the `tunnel-gateway` container image. The setup component runs from that same image. The stack has one other image, `tunnel-client`. Your network's HTTP forward proxy is a separate system from `mcp-proxy`. If that forward proxy intercepts TLS, each image whose connections it inspects must trust its certificate authority (CA).